**`caller` on web search and web fetch results**

The `caller` field is optional on both the `web_search_tool_result` and `web_fetch_tool_result` input blocks in the beta Messages API of the Claude API. It accepts one of three objects. `BetaDirectCaller` has type `direct` and marks a tool invocation directly from the model. `BetaServerToolCaller` has type `code_execution_20250825` plus a `tool_id`, and marks an invocation generated by a server-side tool. `BetaServerToolCaller20260120` has type `code_execution_20260120` and also takes a `tool_id`.

```json
"caller": {"type": "direct"}
```